**I run Claude Code in auto mode most of the day. When it kicks off a Seedance video through QuickDesign, do I get any chance to catch a bad plan?**

You do, though it's a window and not a pause. Under the QuickDesign skill, Gate 1 (the plan summary that precedes paid generation) still fires in auto mode but doesn't block. Claude writes out the full plan as text, in the same format as in normal mode, before the bash call. It then invokes the generation immediately, in the same turn. You read the plan while the job runs, which the skill puts at about 1-3 minutes for a Seedance segment. If the plan was wrong, you interrupt by killing the background task.